An open-source project wants a triage helper that works with GitHub and its built-in tools without constant supervision. The maintainers are few, so they accept automatic screening, except for shell commands, which a person must see first.

Claude Managed Agents (beta, header `managed-agents-2026-04-01`) lets each toolset carry its own default. Set `auto`, where the server evaluates every call, on both toolsets, and override `bash` with `always_ask` through `configs`. In the Python SDK:

```python
agent = client.beta.agents.create(
    name="Triage Helper",
    model="claude-opus-5-6",
    mcp_servers=[
        {"type": "url", "name": "github", "url": "https://mcp.example.com/github"},
    ],
    tools=[
        {
            "type": "agent_toolset_20260401",
            "default_config": {"permission_policy": {"type": "auto"}},
            "configs": [
                {"name": "bash", "permission_policy": {"type": "always_ask"}},
            ],
        },
        {
            "type": "mcp_toolset",
            "mcp_server_name": "github",
            "default_config": {"permission_policy": {"type": "auto"}},
        },
    ],
)
```

The `mcp_server_name` value must match the server's `name` in `mcp_servers`. GitHub calls that the server allows run with no human review.